**Which non-engineering teams at Pendo use Claude Code, and for what?**

Zain Lakhani, Pendo's Chief AI Officer, named two: the finance team and the people analytics team. He said both use Claude Code for everyday work, and he gave three examples of the tasks involved, which were querying financial data, building board memos and creating dashboards. Pendo is a company that provides product analytics and AI tools. Lakhani gave these examples in Anthropic's customer Q&A to show that Claude Code use at Pendo goes well beyond engineering.